Dmitri is a QA engineer on his company's Team plan. He wants Claude to manage a running list of regression fixes, but the screen tells him "Project coordinator is off for your organization".

The message concerns Claude Code Projects, a public beta on Pro, Max, Ultra, Team, and Enterprise plans in which Claude coordinates related work from one conversation and starts a thread per task. On Team and Enterprise plans, the fix is to ask an Owner to turn Projects on. The same request applies in two other cases: when the **Projects** item doesn't appear at all, and when the message reads "Projects aren't available to you right now".

If Dmitri is on a custom role, he should ask the Owner to check the permissions that his role needs.